# Where cURL fits in the claude-api skill

Of the eight languages covered by `claude-api`, the open-source Agent Skill for building on the Messages API and Claude Managed Agents (beta), cURL is the odd one out in two respects.

The first concerns the tool runner, a beta feature that belongs to the skill's tool use (function calling) guidance. Seven languages have it, and it does not apply to cURL.

| Coverage | Python, TypeScript, C#, Go, Java, PHP, Ruby | cURL |
| --- | --- | --- |
| Messages API | Yes | Yes |
| Managed Agents | Yes (beta) | Yes (beta) |
| Tool runner | Yes (beta) | Not applicable |

A developer working in cURL therefore has material for both surfaces but none for the tool runner.

The second concerns projects outside the list of eight. Rust, Swift and C++ are unsupported languages. The skill still helps with such a project, but it provides cURL/raw HTTP examples in place of SDK documentation. Someone writing a C++ program that calls the Messages API receives examples at the HTTP level.

Which material Claude loads depends on automatic detection. The skill infers the language from files in the project, so the developer does not need to declare it: `requirements.txt` is a sign of Python, `tsconfig.json` of TypeScript and `go.mod` of Go. A repository that holds more than one language is settled by a question from Claude about which language applies.